Sometimes a Python program should step through a Claude API listing one page at a time instead of letting a `for` loop fetch all pages. In the Anthropic Python SDK, given `first_page = client.messages.batches.list(limit=20)` for Message Batches, the items on that page are in `first_page.data` and the pagination cursor is `first_page.last_id`. Checking for another page is done with `first_page.has_next_page()`, and fetching it with `first_page.get_next_page()`. The third manual-control method on the object is `first_page.next_page_info()`.